A developer maintains a meeting-notes product whose customers use Claude through it. He has been asked to write code that looks up each customer's eligibility for zero data retention (ZDR), and he wants Claude's help with it.

The `claude-api` skill, an Agent Skill bundled with Claude Code, includes a subcommand for writing code that checks which end customers are eligible for ZDR:

```text
/claude-api customer-zdr-eligibility
```

If the subcommand doesn't show up, several conditions are worth checking. It needs the latest version of Claude Code. It isn't available when Claude Code runs through a cloud platform, nor when it runs through a Claude apps gateway. Turning telemetry off also makes it unavailable. A developer whose Claude Code goes through a gateway, or who disabled telemetry earlier, won't have the subcommand even on the newest version.